**Glossary for the Claude Console agent builder**

These terms come up when an agent is configured for Claude Managed Agents, which is in beta on the Claude API and Claude Platform on AWS.

**Agent definition.** The configuration that describes one agent. The Console's visual builder divides it into four groups of fields: Model and system prompt, MCP servers, Tools, and Skills.

**System prompt.** The text written for the agent in a full-width editor. It belongs to the same group as the choice of model.

**MCP server.** A remote server that is added to the agent by its URL. The developer also authenticates the agent, so that it can take action on the developer's behalf.

**Tools.** The group that extends what the agent can do. It draws on a pre-built agent toolset and on MCP tools.

**Skill.** An attachment picked from the organization's library. A skill is either an Anthropic skill or a custom skill.

**Inline session runner.** The part of Console that starts a test session directly once the agent is configured. No other route checks as quickly whether the system prompt and the selected tools lead to the expected behavior.

**Session.** A stateful resource in Managed Agents. Code creates one by referencing an agent ID and an environment ID.

**Transcript.** The stored record of a session. Because sessions are stateful, a transcript persists until the developer deletes it. Managed Agents is not eligible for zero data retention (ZDR), except for self-hosted Managed Agents under Legacy ZDR.